A city parking app answers permit questions with a Haiku model, while its back office is trying out Claude Fable 5.2 for policy drafting. The lead developer would like to tune reply thoroughness on both and needs to know whether these families allow it.

The effort parameter controls how many tokens Claude spends when responding. On the Claude API it is available through both the Messages API and Managed Agents for Claude Fable 5.2, Claude Fable 5.1, Claude Fable 5, Claude Mythos 5.2, Claude Mythos 5.1, Claude Mythos 5 and Claude Mythos Preview. Claude Haiku 5.5 is the only Haiku model listed.

The drafting tool on `claude-fable-5-2` can therefore set `output_config.effort` on its Messages API requests. The permit bot can do the same if it runs on `claude-haiku-5-5`. Availability on other platforms is listed separately and can differ.